`RunToCompletion(ctx)` is a method on the beta tool runner in the Claude Go SDK that returns the final message and an error. The runner itself comes from `client.Beta.Messages.NewToolRunner`, which accepts a slice of `anthropic.BetaTool` values and an `anthropic.BetaToolRunnerParams`. The model, token limit and messages sit inside its `BetaMessageNewParams` field. Here `searchDocuments` is a runnable tool defined earlier with `toolrunner.NewBetaToolFromJSONSchema`.

```go
runner := client.Beta.Messages.NewToolRunner(
	[]anthropic.BetaTool{searchDocuments},
	anthropic.BetaToolRunnerParams{
		BetaMessageNewParams: anthropic.BetaMessageNewParams{
			Model:     anthropic.ModelClaudeOpus5_6,
			MaxTokens: 1024,
			Messages: []anthropic.BetaMessageParam{
				anthropic.NewBetaUserMessage(anthropic.NewBetaTextBlock(
					"Search for information about the climate of San Francisco",
				)),
			},
		},
	},
)

finalMessage, err := runner.RunToCompletion(ctx)
```